**Q: We're porting our Azure federation code from Python to other languages. Is the option called `identity_token_provider` in every Anthropic SDK?**

No, each SDK names it differently. This option supplies the identity token (on Azure, the Microsoft Entra token) for Workload Identity Federation with the Claude API:

| SDK language | Option |
| --- | --- |
| Python | `identity_token_provider` |
| TypeScript | `identityTokenProvider` |
| PHP | `identityProvider` |
| C# | `IdentityTokenProvider` |
| Go | `option.WithFederationTokenProvider()` |
| Java | `IdentityTokenConfig` |
| Rust | `.identity_token()` |

Once you supply it, the SDK exchanges the identity token for an Anthropic access token and handles the refresh loop. Where the option takes a token provider, the SDK calls that provider again on each refresh.